Priya maintains the back end of a small travel-booking company, and she has the ID of a Claude Managed Agents session that one of her colleagues started. She wants to know which threads exist inside that session, but she doesn't have any of their IDs yet.

The Claude API's beta sessions API answers this with the List Session Threads endpoint. It is a GET request, and its path needs only the session's ID, because threads are addressed underneath the session that they belong to:

```
GET /v1/sessions/{session_id}/threads
```

Priya puts her session's ID in place of `{session_id}` and ends the path at `/threads`. A request about one particular thread would add a `{thread_id}` segment after `/threads`, but listing leaves that segment out.